A grant-writing assistant splits its work: the main agent hands the budget narrative and the literature summary to other agents. Its developer watches from a terminal and sees the handoffs and replies, yet suspects more is going on inside the delegated work.

He is right. In a multiagent Claude Managed Agents session, the terminal view of `ant beta:sessions connect` (`ant` CLI 1.32.0 or later) follows only the primary thread. That thread includes the messages exchanged between the agent the session runs and the agents it delegates to, which explains why the handoffs appear. The other threads are not followed there.

For the complete picture he adds `--web`:

```bash
ant beta:sessions connect sesn_011CZkZAtmR3yMPDzynEDxu7 --web
```

This opens the Claude Console's session viewer in his browser, and that viewer follows every thread of the session.